Re-provisioning every affected member is the price a company pays if it merges or splits its Claude Enterprise organizations after the rollout is underway. Because of that cost, the number of organizations should be chosen with extra care at the start. This choice is known as organization topology, and it sits on the list of four hard-to-undo settings with domain claiming, group structure, and data retention.